**A member uploaded one file to a project and another to a chat. Where in the Compliance API do I find each file's Purview sensitivity label?**

The answer differs by location. Microsoft Purview sensitivity labels, also called MIP labels, came to the Compliance API on December 9, 2026, in beta for Claude Enterprise organizations.

The Activity Feed is the broader place: it shows the labels of files that members upload to a chat or to a project, so both of your files are covered there.

For the chat file you have two more options. The file metadata endpoint and the chat messages endpoint can return the labels of files in chats. That part of the release named only files in chats, so use the Activity Feed for the project upload.